A consultant is preparing a spreadsheet of spending caps for a client and needs a column that says which group, seat level or service a limit is attached to. The client uses the Anthropic Terraform provider (public beta), where the `anthropic_beta_effective_spend_limits` data source returns its rows in `items`. In each row, the `scope` block and the `source` block have three variants that fit these cases, and each has exactly one read-only string. The `organization_service` variant has `service`, the `rbac_group` variant has `rbac_group_id`, and the `seat_tier` variant has an attribute also named `seat_tier`. Under `source`, the paths are:

```
items.source.organization_service.service
items.source.rbac_group.rbac_group_id
items.source.seat_tier.seat_tier
```

The same three paths exist with `scope` in place of `source`. The repeated word in the last path is correct, because variant and attribute share a name.